`client.beta().webhooks().unwrap(...)` is the Anthropic Java SDK's beta method for verifying a Claude Managed Agents webhook. It checks the signature, checks the timestamp and parses the event. The alternative outcome to a parsed event is a thrown `AnthropicWebhookException`.

```java
var webhookEvent = client.beta().webhooks().unwrap(UnwrapWebhookParams.builder()
    .body(rawBody)
    .headers(Headers.builder().putAll(requestHeaders).build())
    .build());
```

Here `rawBody` is the incoming request body as received, and `requestHeaders` holds the incoming request's headers.